Verbatim quotes copied from a counterparty's contract are text an attacker controls, which makes a file of such quotes the riskier one to open in a spreadsheet. For this reason the README of Anthropic's `diligence-grid` template identifies the sources CSV as the larger formula-injection exposure. It states that uploaded contracts routinely hold strings such as `=cmd|...` (DDE on older Excel) or `=HYPERLINK(...)` (exfiltration), which Excel and Google Sheets would run as formulas on opening unless the cells were neutralized first.